**When to set a session budget**

The Claude Managed Agents session budget, an enforced cap on what a single session can spend at list prices, is the control to reach for whenever a session runs without a human watching. Typical cases are cron-driven deployments, webhook-triggered agents, and long multiagent jobs where the coordinator's fan-out depends on the data. The budget must be set when the session is created, and it uses the `managed-agents-2026-04-01` beta header. At the cap, the session goes idle with the stop reason `budget_reached`.